Searching inside files for text, in Anthropic's beta Managed Agents API, is done with a regular expression, and the result is the set of matching lines. The search looks at what the files contain. A call provides the expression through a string field named `pattern`, and the tool that carries out the search is `grep`, part of the `agent_toolset_20260401` toolset.

```json
{ "pattern": "func main" }
```